**Which fields are required when creating a Claude user profile?** I'm writing validation for our signup flow and want to reject incomplete payloads before they reach `POST /v1/user_profiles`.

**Answer:** None are required. A user profile, which lets Anthropic tell one end customer's requests from everyone else's, can be created with no identifying information at all. A name, metadata and every other detail are optional, so how much you send is your choice. Even this body is accepted:

```json
{}
```

The response to that request is the new user profile with its `uprof_` ID, just as it is for a fuller request. Your validator doesn't need to insist on any field being present.